Crossword clues are written by `claude-haiku-4-5` in a puzzle app, and a weekly report collects the hints that a stronger model gave it. Since that helper changed from `claude-opus-4-8` to `claude-opus-5-6`, the report has been empty, although clues still arrive.

The report reads `.text` unconditionally from each `advisor_tool_result` block's `content`, the output of the Claude API advisor tool (beta, `betas=["advisor-tool-2026-03-01"]`). Claude Opus 4.8 returns plaintext there. Claude Opus 5.6 encrypts its advice, so `.text` yields nothing and the payload sits under `encrypted_content`. Reading that field instead does not help: it cannot be read, only replayed by appending the full `response.content` to `messages`.

Guard the access in Python:

```python
if block.content.type == "advisor_result":
    report.append(block.content.text)
```

If readable hints matter, use `claude-opus-4-8` as advisor again in new conversations.